`login_client_id` and `login_scopes` are the terminal login fields of an `auth.issuers` entry on a self-hosted Claude Managed Agents server. `login_client_id` has no default and holds the client ID of the application that terminal login uses. Among all the OpenID Connect issuers listed, just one may set it. `login_scopes` lists the scopes that the login asks for, defaults to `[openid]`, and needs `login_client_id`.